Before spending a week writing down her bookkeeping practice's month-end routine for an AI agent, Ingrid has a worry. If the practice later picks an agent from a different company, will her instructions be locked to the first supplier?

Anthropic addressed this for Agent Skills, the open standard that gives agents specialized knowledge and workflows. In its Oct 22, 2026 announcement that it had donated the standard to the Agentic AI Foundation under the Linux Foundation, Anthropic stated: "A skill you write for one agent isn't tied to one vendor."

To put her work under that claim, Ingrid writes the routine as a skill. In Agent Skills, that means a folder with a SKILL.md file that teaches an agent a task, along with any scripts or reference material it needs. By Anthropic's account, the month-end skill she writes for one agent is not bound to that agent's vendor.